**When exactly do I supply `efs-2026-10-01` myself?**

Supply it on workspace requests that set `inference_data_privacy`. Those include attaching Enterprise Frontier Safeguards (EFS, in beta) customer-owned storage to a workspace and detaching it. The Anthropic SDKs treat the two groups of Admin API calls differently. On External Storage requests, which work with Anthropic's record of your bucket (registering it, for example), the SDK adds `anthropic-beta: efs-2026-10-01` automatically. On the workspace requests it leaves that header out, so you pass the value to the SDK. The `ant` CLI has the same split, and there you give `efs-2026-10-01` with `--beta`. With cURL, every one of these requests sends the header.